Even encrypted advice can reveal whether it ran into an output cap. Set `max_tokens` on the definition of the beta advisor tool (Claude Messages API, where an executor model consults an advisor model), and either result variant, `advisor_result` or `advisor_redacted_result`, gains a field for why the advisor's sub-call ended. That field is `stop_reason`. It shares its values with the top-level Messages API field, reads `"max_tokens"` at the cap and typically `"end_turn"` otherwise, and is omitted when no cap is configured.

```json
{
  "type": "advisor_redacted_result",
  "encrypted_content": "EqQBCkYIBRgC...",
  "stop_reason": "max_tokens"
}
```